A systems administrator at a logistics company is adding a Box server to Claude Desktop, and sign-in is refused without the OAuth client's secret. He plans to paste the secret into the Enterprise Admin Console.

For a managed MCP server set to **Bring your own client**, two fields supply a secret. **Client secret** is only for a Google Desktop-app client, whose secret begins `GOCSPX-`. A Google **Web application** secret has the same prefix but is confidential, so the client must be the **Desktop app** type. **Client secret helper script** works for any identity provider and takes the full path of a script on the device that prints:

```json
{"clientSecret": "…"}
```

Box is not Google, so he uses the script field, and he fills in **Authorization server**, which either field requires. Set one secret field, not both. In a configuration file that sets both, the script wins.